A developer whose Claude Opus 5.6 agent loses time to test suites and builds can tell the model to speed up slow commands in two places. Putting the instructions in the system prompt saved about 8 percent in Anthropic's measurements. Sending them during the conversation as a system message saved about 15 percent of average time, kept quality similar, and raised cost a little. The second route is the recommended one for the slow-command reminder, which includes instructions such as:

```text
Still run every test and check you normally would, just as often, including the slow ones.
```